**Q: I was expecting `human_review` to be a true/false flag in the JSON I get from archiving a workspace. What does that privacy section really look like?**

In Anthropic's example response, `human_review` is an object with a `type` field. Archive Workspace (`POST /v1/organizations/workspaces/{workspace_id}/archive`) in the Claude API's beta organization API returns a `BetaWorkspace` object, and its `inference_data_privacy` field holds three such entries. The example shows `human_review` with type `"disabled"`, while `safeguards_storage` and `transcripts_storage` both have type `"internal"`:

```json
"inference_data_privacy": {
  "human_review": {
    "type": "disabled"
  },
  "safeguards_storage": {
    "type": "internal"
  },
  "transcripts_storage": {
    "type": "internal"
  }
}
```

Have your code read each entry's `type` string.